Jonas leads a data engineering team whose Claude Code sessions keep quoting an outdated vendor wiki. He wants the wiki out of reach whether Claude opens a page with its built-in fetching tool or runs a download command in the shell. His first idea is one line in the sandbox settings.

That line, an entry in `deniedDomains`, isn't enough. Claude Code's sandbox lists apply to sandboxed shell commands, and Claude's WebFetch tool can still reach the host if the self-hosted Agent Proxy allows it. To cover both routes, Jonas blocks the wiki at the proxy and keeps his runners, the machines hosting sessions, under the runner egress rule.

At the proxy he either writes a request hook or verifies that no Claude Tag bundle, directly added connector, or directly added domain allows the wiki, even by wildcard. Some hosts, such as Anthropic hosts allowed by default, are reachable without a bundle.